Writing to the config comes last when a setting in a corporate practice profile is edited through Anthropic's corporate-legal plugin (repository anthropics/claude-for-legal). Claude's instructions put five actions ahead of it: asking what the user wants to adjust, displaying the value now in place, requesting its replacement, describing the downstream effects, and getting confirmation. Changes are to be handled singly, without repeating the questions of the full setup interview. The skill that prescribes this order is `/corporate-legal:customize`.